**Can an MCP server offer autocomplete when someone fills in a URI template?**

*My users have no idea what format the city names or airport codes should be in.*

Yes. In the Model Context Protocol (MCP), a resource template is a parameterized URI, and a server that declares the `completions` capability can suggest values for its parameters. The client asks for suggestions with the `completion/complete` method.

With `weather://forecast/{city}/{date}`, a user who types "Par" for `city` might be offered "Paris" or "Park City". With `travel://flights/{origin}/{destination}`, typing "JF" for `origin` might bring up "JFK". Your users can discover valid values this way without knowing the exact format in advance. The condition to remember is the capability declaration: suggestions come from servers that declare `completions`.